**Q: We access Claude through a cloud platform, not directly. To offer our customers zero data retention on Covered Models, can I accept the terms in the Anthropic portal today and move the eligible traffic over?**

Not in that order. If you use Claude through a cloud platform, contact your Anthropic account team before you accept the Platform Zero Data Retention terms. Then wait for them to confirm that zero data retention (ZDR) is on before you move eligible customers' traffic. How you separate that traffic depends on which platform you use: Amazon Bedrock, Claude Platform on AWS, Claude Models on Google Cloud (Google managed or Anthropic managed), or Microsoft Foundry. This applies to Legacy ZDR, and only eligible platforms can offer it to customers.